# Worked Example: Two Teachers and the State Check

These two cases trace the instructions in Anthropic's `k12-lesson-differentiation` skill for Claude for Teachers.

**Case 1.** A teacher uploads a science lesson that references OpenSciEd and writes, "I teach in Texas, and my students are at different levels."

1. The remark about levels is an implicit trigger, so the skill is loaded before any clarifying question about the lesson, tiers or student levels.
2. Because the upload references OpenSciEd, the curriculum is confirmed, and the teacher plan uses its discourse language and structures.
3. "I teach in Texas" is a state signal; TEKS codes or a tea.texas.gov URL would also count. Every `find_standard_statement` call to the Learning Commons Knowledge Graph carries the state as `jurisdiction="<state>"`, and the output uses state framework codes, not national proxies.
4. Once the teacher has answered the draft offer and the path is set, Claude states its plan in one or two sentences and, if a task-list or to-do tool is available, outlines the steps there too.

**Case 2.** Another teacher asks Claude to tier an existing lesson and gives no sign of a state. The subject decides the next move. A math or ELA lesson proceeds on CCSS and a science lesson on NGSS, with this footer line in the teacher plan:

*"Standards applied using [CCSS / NGSS] — if you're in Texas, Virginia, Oklahoma, or another state with a distinct framework, share your state and I'll re-anchor."*

A social studies lesson gets no default: Claude asks which state the teacher teaches in before proceeding.